**With several clients set up in the product-legal matter-workspace skill, can Claude look into one client's folder while I'm on another? And does it change files without telling me?**

The `matter-workspace` skill in Anthropic's `anthropics/claude-for-legal` repository sets a rule for each concern. On reading, it instructs Claude never to read across matters (each client's or engagement's separate workspace) unless `Cross-matter context` is set to `on` in the practice-level CLAUDE.md, the practice profile at `~/.claude/plugins/config/claude-for-legal/product-legal/CLAUDE.md`. On writing, the skill's instruction is: "Show the user what changed and confirm before writing."